**Q: How does `lesson.json` store the investigation tasks for a science lesson, and what if students and the teacher both need to see the same data table?**

The `k12-lesson-plan-creation` skill, in Anthropic's anthropics/k12-teacher-skills repository, stores each investigation or explanation task under a numbered key, `shared.t1` through `shared.tN`. Each task has this shape:

```
{teacher: <facilitation script>, student: <the task as students read it>, stimulus?: [data table or diagram blocks both pages show]}
```

The `teacher` field is the facilitation script, and the `student` field is the task in the wording students read. A shared data table belongs in `stimulus`, an optional list of data-table or diagram blocks that appear on both the teacher page and the student page.